Getting the complete log stream of the Anthropic TypeScript SDK into pino takes more than one setting. Left at its default level, `"info"`, pino suppresses debug messages even when the SDK delivers them. So build the logger with `pino({ level: "debug" })`, pass a child logger named `Anthropic` through the client's `logger` option, and set `logLevel: "debug"` beside it.

```typescript
import pino from "pino";

const logger = pino({ level: "debug" }); // "info" would hide debug output

const client = new Anthropic({
  logger: logger.child({ name: "Anthropic" }),
  logLevel: "debug" // SDK sends all messages
});
```